Renaming a Claude Tag Bundle credential takes one line of text with no more than 255 characters, for example "Internal billing API". A Bundle credential is a secret that a Bundle stores for an outside service. The new name goes in the optional `display_name` body parameter of the beta Update Bundle Credential endpoint in the Claude API, `POST /v1/organizations/claude_tag/bundles/{bundle_id}/credentials/{credential_id}`.